**Who can take a custom connector away from a whole Claude organization**

Removing a custom connector on a Team or Enterprise plan affects every member, and the action belongs to Owners. Enterprise plans extend it to members with a custom role that covers managing the organization's libraries. Either person finds the connector's row in **Organization settings > Connectors**, opens its three-dot menu, and confirms the option with a label like **Remove from your organization** or **Remove from your team**.